# Look-Alikes: Pairs That Claude Sonnet 5 Developers Mix Up

Some Claude Sonnet 5 values differ from a neighbor by a prefix or a digit. Each pair below is separated by one question.

**`anthropic.claude-sonnet-5` or `global.anthropic.claude-sonnet-5`?** Ask which Bedrock route is in use. Amazon Bedrock takes the shorter ID, and Amazon Bedrock (bedrock-runtime) takes the one that begins with `global.`.

**Amazon Bedrock or Claude Platform on AWS?** These are separate platforms. Claude Platform on AWS uses bare `claude-sonnet-5`, exactly as the Claude API, Microsoft Foundry, and Claude Models on Google Cloud (Google managed or Anthropic managed) do.

**$2.50 or $4?** Both are prompt cache write prices per million tokens (MTok) on Claude Sonnet 5, and both exceed its $2 base input price. The 5-minute cache costs $2.50 to write and the 1-hour cache costs $4. A cache read on this model is $0.20 / MTok.

**555k or 750k words?** Each estimates what 1M tokens hold. About 555k words, or 2.5M Unicode characters, is the figure for the current tokenizer that Claude Opus 4.7 introduced. About 750k words applies to models before it. Separately, 200k tokens is roughly 150k words.

**Version 5.5 or 5.6 for 300k output?** On the Message Batches API, the `output-300k-2026-03-24` beta header raises output to 300k tokens for Claude Sonnet 5 and for these models: Claude Haiku 5.5, Sonnet 5.5, Sonnet 4.6, Opus 5.5, Opus 5, Opus 4.8, Opus 4.7, and Opus 4.6. The 5.5 versions of Sonnet and Opus are named, whereas Claude Sonnet 5.6 and Claude Opus 5.6 are absent from the list.